**Questions and Answers About Teamwork in Meko**

*What is Meko?*
Meko is a plugin in the Claude marketplace. Its listing calls it a data-persistence cloud platform for hybrid teams and carries the tagline "Shared context for agents that work and learn together."

*What does Meko mean by a hybrid team?*
A hybrid team is one whose members include both AI agents and humans.

*What can teammates share through Meko?*
Users can share two kinds of material with teammates: agent memory and knowledge base documents. The recipients can be agents or humans.

*Is everything shared with everyone?*
Meko describes the sharing as selective. Its stated purpose is that everyone can work together and learn from each other.

*Which tools relate to agent memory?*
Eight of the plugin's tools have names that begin with `memory_`. They are `memory_add`, `memory_update`, `memory_promote`, `memory_search`, `memory_get_all`, `memory_get_by_id`, `memory_delete_by_id` and `memory_delete_all`. Two of the names contain "get" and two contain "delete", and in each pair one ends in `_all` and the other in `_by_id`.

*How can a person see what an agent has been doing?*
Agent traces are stored in Meko's visual portal. According to the listing, the portal lets users see what the agent thought or did. That view covers ordinary conversations as well as agentic work.